**My drift check says the Claude IP allowlist differs from our config, but I literally just sent that config. Why?**

The Claude Admin API's IP allowlist endpoints (beta, header `admin-ip-allowlist-2026-10-22`) normalize every range, so the stored text can differ from what you sent:

| You send | The list holds |
| --- | --- |
| `203.0.113.5/24` | `203.0.113.0/24` |
| `203.0.113.5` | `203.0.113.5/32` |
| `2001:DB8:0:0::/48` | `2001:db8::/48` |

Normalize your copy the same way before comparing. The write response is also sorted as text, so its order may differ from yours. The `ip_ranges_version` field, which identifies a list, depends on the ranges alone. Two identical lists share a version, and turning the allowlist on or off doesn't alter it.